**My understanding is that agent-wallet-policy in Circle Skills is the skill for checking a wallet's current spending limits. Have I got that right?**

You have. In the Circle Skills plugin from the Claude marketplace, agent-wallet-policy views the spending policy on a Circle agent wallet, and it does so through the `circle` CLI (command-line interface). The policy it shows consists of USDC caps at four levels: per-transaction, daily, weekly and monthly. Its description says to use it when the user wants to inspect current limits. A request such as "what is the weekly USDC cap on my Circle agent wallet?" is the kind of case that agent-wallet-policy is meant for.